The validation success branch of the Client ID Metadata Documents flow in Model Context Protocol (MCP) version 2026-07-28 leads from consent to an access token. The authorization server shows the user a consent page with the `client_name` and, once the user approves, sends an authorization code via the `redirect_uri`. The MCP client exchanges the code for an access token using the same URL `client_id`, then sends MCP requests to the MCP server with that token.